**How many beta headers does an advisor setup take?**

Exactly one, and it is tied to one API. A developer who wants a lower-cost Claude executor model to ask a higher-intelligence advisor model for a plan is using the advisor tool, a beta feature of Claude Platform. Its required beta headers come to a single entry, associated with the Messages API alone and not with Managed Agents. Note the hyphens in the date, which differ from the tool type `advisor_20260301`. The header is `advisor-tool-2026-03-01`.